# Troubleshooting: a Claude Code plugin or its commands can't be found

**Symptom A.** You run `/plugin install <name>` in a Claude Code session and see:

```
Plugin "<name>" not found in any marketplace
```

**Meaning.** The command looks the name up in your marketplaces, the plugin catalogs added to your Claude Code setup. Had one of them listed the plugin, its details would have opened in the `/plugin` panel. The message says that none of them has it under that name.

**Check the name.** Run `/plugin` in an interactive session and search the **Discover** tab, which lists the plugins that your marketplaces offer.

**Check that the official marketplace is present.** Claude Code adds `claude-plugins-official` by itself when you first start an interactive terminal session. That automatic step doesn't happen when a managed policy blocks it or when the `CLAUDE_CODE_DISABLE_OFFICIAL_MARKETPLACE_AUTOINSTALL` variable does, so look at both if the marketplace is missing.

**Symptom B.** You have `ralph-wiggum` from the deprecated `claude-code-plugins` marketplace and can't find its commands.

**Meaning.** The plugin now goes by `ralph-loop`, and `/ralph-loop:` is the prefix for its commands.

**Fix.** Try the `/ralph-loop:` prefix first. If no such commands are available, install the renamed plugin from the official marketplace in your shell:

```
claude plugin install ralph-loop@claude-plugins-official
```